**Is there a quick way to get Claude to start a CIM for a deal?**

Yes. The Investment Banking plugin in Anthropic's GitHub repository anthropics/financial-services includes a `/cim` command, and its purpose is to draft a Confidential Information Memorandum, usually shortened to CIM. The command takes one argument, the name of the company the memorandum is about:

```
/cim [company name]
```

You replace the bracketed text with the actual company. The definition lives in `plugins/vertical-plugins/investment-banking/commands/cim.md`, where the description reads "Draft a Confidential Information Memorandum" and the argument hint is `"[company name]"`. The plugin's README lists `/cim` among its commands, alongside others such as `/teaser` and `/buyer-list`.